**I assumed the branding rules were all-or-nothing obligations.** Either we must show Claude's name, or, if it's voluntary, we can word it however we like. Which is it for Claude Managed Agents?

Neither. A partner integrating Claude Managed Agents (currently beta) decides whether to use Claude branding at all, because it is optional. Once the product references Claude, Anthropic's lists apply. Allowed: "Claude Agent" (preferred for dropdown menus), "Claude" within a menu already labeled "Agents", and "{YourAgentName} Powered by Claude" if you have an existing agent name. Not allowed: "Claude Code", "Claude Code Agent", "Claude Cowork", "Claude Cowork Agent", Claude Code-branded ASCII art, and visual elements that mimic Claude Code.